A developer at an events company has a seating chart that already renders in Claude as an MCP App, which is an interactive UI for an MCP server. He wants Claude to be able to move a guest to another table, and he isn't sure where that code belongs.

It belongs in the view. In MCP Apps, a view is one rendered instance of the app's UI in Claude, such as the seating chart that a planner has open on screen. To give Claude an action in the app, he registers an app tool in the view's script. He can call `app.registerTool` with a schema library, or set the `onlisttools` and `oncalltool` handlers with his own JSON Schema.

Once the tool is registered, Claude can change what the chart shows while the planner has it open. App tools aren't available in every organization or conversation.